**Asking Claude Code about an Asana workspace**

Checking where a project stands can be as direct as typing "Show me the status of the Q2 Planning project" into Claude Code. Plain requests likewise cover finding one's unfinished tasks due this week, adding a self-assigned task to a project such as Marketing, or listing every section in a project such as Product Launch. These examples come from the marketplace listing for the Asana plugin, and they apply after the user has connected an Asana account.